**The signing algorithm setting also governs refreshed ID tokens**

The signing algorithm setting of an app that uses signing in with Claude (a Beta Service) selects ES256 or RS256 for its ID tokens, and it applies to refreshes as well as sign-ins. A refresh uses whatever the setting is at that time. Once a switch made in the Claude Console has taken effect, refreshed ID tokens carry signatures from the new algorithm. People who signed in before the change are included.